**Switches that wiped the environment**

Yuki added one variable to her TypeScript Claude Agent SDK script to silence some of the context that Claude Code adds to a session. Afterwards, the variables set in her shell no longer reached the agent.

The Agent SDK has two channels for turning off built-in context. Settings keys go through the `settings` option, in both TypeScript and Python, and environment variables go through the `env` option. In TypeScript, `env` replaces the inherited environment, so `process.env` must be spread into it:

```typescript
import { query } from "@anthropic-ai/claude-agent-sdk";

for await (const message of query({
  prompt: "Summarize this repository",
  options: {
    settings: { includeGitInstructions: false },
    env: { ...process.env, CLAUDE_CODE_DISABLE_CLAUDE_MDS: "1" }
  }
})) {
  if (message.type === "result") console.log(message.subtype);
}
```

Here the settings key removes the built-in commit and pull request instructions and the git status snapshot, while the variable turns off every CLAUDE.md file.